The same intent, such as filtering results, can appear in a product as chips, as segmented controls, as dropdowns or as facets. Because the labels differ while the purpose is shared, Claude searches more broadly when the prompt mentions each one. For that reason, a pattern consistency audit prompt in Claude Cowork should name the variants to search for.